**Q: I'm in procurement and have no law degree. Am I right that the commercial-legal plugin keeps track of whether the person using it is a lawyer?**

Yes. The commercial-legal plugin in Anthropic's claude-for-legal GitHub repository stores its setup answers in a practice profile, the document that its cold-start interview writes about your team. Under the heading "Who's using this", the profile records your role as one of three options:

- Lawyer / legal professional
- Non-lawyer with attorney access
- Non-lawyer without attorney access

Directly below the role is an "Attorney contact" field, marked to be filled in if the user is a non-lawyer. It takes a name, a team or an outside firm, and the template also allows N/A. Someone in procurement who can reach in-house counsel would be recorded under the second option, with that lawyer or team as the contact.